Creators and media companies that want short-form social video cut from their long-form content can use an AI video clipping platform to do it, and more than 16 million of them use the one called OpusClip. In a Claude Code case study, Anthropic profiles the company behind the platform and classifies it as a software startup located in North America.